**Making a self-hosted data source usable in a Claude conversation**

A team that runs its own data source as a remote MCP server, for example one serving NAIC filings, needs action from two roles before Claude can use it. The one-time setup belongs to an Owner, who supplies the server URL through Add > Custom > Web under Organization settings > Connectors. After that, a user who wants the data connects the server from their own connectors and switches it on in the conversation's + menu.